**`status: "running"` on the first result makes a call async**

`status: "running"` on a custom tool call's first `tool_result` is what keeps the call open for late results, the outputs that an application sends afterward under the same `tool_use_id`. If the first result has no `status`, the Claude API treats it as final, whatever its `content` says, and the call accepts no late results. On a model that supports async tools, the first result should therefore look like this:

```json
{
  "type": "tool_result",
  "tool_use_id": "toolu_01",
  "content": "Started job 12. The tests are still running.",
  "status": "running"
}
```